The Claude for Government web portal is a browser-based site for administrators, distinct from Claude Desktop and the other Claude apps in which members actually use Claude. Signing in takes four steps. The administrator opens the agency's Claude for Government address with /gateway added to the end, types a work email, and selects Continue, which brings up the agency's usual sign-in page. After signing in there, the administrator acknowledges the system-use notification.